`new_checksum` and `previous_checksum` are fields on two activity types in Anthropic's Compliance API feed (`GET /v1/compliance/activities`): `claude_code_user_memory_updated` and `claude_code_user_settings_updated`. The first type covers a user's synced private Claude Code memory, and the second covers a user's synced Claude Code settings. On each, `new_checksum` is the checksum of the synced data after the change and `previous_checksum` is its checksum before the change. `previous_checksum` is null when the store did not exist. Both are optional strings or null.